`limits.max_event_read_bytes` needs a value above the size of any session that holds hundreds of megabytes of events when self-hosted Claude Managed Agents is upgraded from 0.16.0 or earlier. Add server memory along with the higher limit. A session that large can otherwise end permanently. To judge whether a session is in that range, use the estimate that 10,000 turns take about 140 MB.